**Running sandboxes stop when normal retention returns on Compose**

Running sandboxes get stopped on Docker Compose when a self-hosted Claude Managed Agents deployment applies its usual workspace retention value again after a restore. Prepare a terminal with four variables unset: `CMA_SANDBOX_WORKSPACE_KEEP`, `ANTHROPIC_BASE_URL`, `ANTHROPIC_AUTH_TOKEN`, and `ANTHROPIC_API_KEY`. Stacks that rely on an exported `COMPOSE_FILE` need it exported there too. From the Compose directory of the release that is running, use:

```
docker compose up --build -d
```

Kubernetes operators instead go to the top directory of the running release's archive and apply its values files to the sandbox chart through `helm upgrade`.